# Worked Example: A Claude Science Analysis That Runs on a SLURM Cluster

Suppose a scientist uses Claude Science, Anthropic's local application for macOS and Linux, for an analysis that will run on her institute's SLURM cluster and later go into a paper.

**Planning.** She describes the task. Plan mode is on by default, so the agent drafts a step-by-step plan and executes nothing until she approves it.

**Approvals.** As work proceeds, requests pass through the human-approval broker, which gates thirteen action kinds. Those include host file access, code execution, network grants, deletions, MCP (Model Context Protocol) tool calls, skill persistence, and remote compute dispatch. Each request appears as one approval card offering to allow it once, for this project, or always. She picks "for this project" for code execution, knowing that a single permission screen lets her review or revoke any decision later. Underneath the broker, an OS-level sandbox applies allowlist-proxy network egress, SSRF and DNS-rebind defenses, and seccomp hardening.

**Dispatch.** From inside the session, the agent sends the job to the cluster and writes the SLURM batch directives automatically. An SSH host, or a serverless GPU account that she supplies, could also have been the target. The same broker gates dispatch targets, which allows Research IT to restrict the hosts that her group's install is permitted to reach.

**Review.** The resulting artifact has four-layer provenance, made up of a description, the code, the conversation, and an environment snapshot, which records how the result was produced. Claude Science is not a validated system. In the typical deployment it serves research, analysis, and draft-support roles, and a qualified scientist or reviewer approves every output before it enters a publication, a regulatory submission, or a validated record. For GxP-regulated workflows, Anthropic advises adding the organization's own CSV/CSA validation assessment of the surrounding process.